A CRM engineer designed her Zoom Contact Center sync on a simple idea: each time an engagement changes state, one event arrives and the customer record updates. Now some records sit in stale states, and she is deciding whether to keep hunting for missing events or change the design. The Contact Center reference in the Zoom plugin, a partner-built Claude plugin, addresses this under event gaps and state-change confusion. It advises adding reconciliation logic instead of assuming that every state transition emits one event. For her, that means the sync stops treating the event stream as a one-to-one record of state changes and gains a step that reconciles its stored state. The reference offers this alongside its other checks, such as attaching listeners before the channel or session starts.